Is automatic clearing of tool uses and thinking on the Claude API eligible for zero data retention (ZDR)? Yes, though the eligibility is not unconditional, because Covered Models are subject to restrictions. Both kinds of clearing are applied in real time. They are the context edits made by context editing, the beta feature that selectively removes content from a growing conversation history before the prompt reaches Claude.